The `cmek_preserve` event records a preservation of content, with CMEK standing for customer-managed encryption key. Within Access Transparency, the Claude Platform feature that reports human access by Anthropic personnel through the Compliance API, it is the single event that automated processing can initiate. Model serving, safety classifiers and abuse-detection pipelines handle content as part of normal operation, and none of them generates the `anthropic_access` events that signal a human view.